A freelance developer, Owen, juggles several client repositories on one laptop. He chose his preferred environment for terminal-started Claude Code cloud sessions once, and it held everywhere, except in one client's repo, where sessions use something else.

Owen made his choice with `/remote-env`, which saves the pick to the `remote.defaultEnvironmentId` key in his Claude Code user settings. User settings are why it applies in every project on the machine until he changes it. The exception arises when the same key is set at a higher-precedence settings layer, such as a repo's project settings. So Owen should look for `remote.defaultEnvironmentId` in that client's project settings.

One case differs: a self-hosted environment ID, which has the form `ccpool_...`, follows a stricter rule about which settings layers Claude Code honors it from.